Did the tests pass, did the ticket close, is the row count right? Checks of that kind, one written per task, give each Claude configuration its score, and the cost per task sits next to it. Plotting those pairs for one model at multiple effort levels produces a score-versus-spend curve. A two-model setup that only tops the default-effort result has not cleared the bar; the standard for a multimodel configuration is the entire single-model curve.